**My sandboxed agent seems to ignore its profile. What did I miss?**

*Both profile files exist, but I haven't touched the container's environment.*

The environment needs two variables set and every competing credential removed. In a sandbox where an agent works for one Linked billing customer (Claude Platform OAuth, in beta), set `ANTHROPIC_CONFIG_DIR` to the configuration directory and `ANTHROPIC_PROFILE` to `customer`:

```bash
export ANTHROPIC_CONFIG_DIR=/path/to/config-directory
export ANTHROPIC_PROFILE=customer
unset ANTHROPIC_API_KEY ANTHROPIC_AUTH_TOKEN CLAUDE_CODE_OAUTH_TOKEN
```

Any other credential can take precedence over the profile, which explains the `unset` line. For Claude Code, also remove the `apiKeyHelper` setting; it is a setting, so `unset` doesn't clear it. These four names are examples from a wider rule: no credential other than the profile should remain in the sandbox.